Institutional knowledge at a startup often lives in people's heads, from product billing codes to where onboarding docs are hosted, according to the Claude Tag guide for startups. To make that knowledge reachable, teams ask Claude in Slack, and it replies with its source or, when lacking confidence, tags the person who owns the topic. Decisions reached in a thread can be written into docs that day, and outdated docs can be flagged. The guide names this use case "Company brain."